**How to adjust the defaults that changed in Claude Code 2.1.353**

Version 2.1.353 of Claude Code, Anthropic's terminal coding tool, changed several behaviors. These steps show what can be turned off or restored.

**1. Turn off fullscreen extras.** The fullscreen transcript shows image thumbnails in the Ghostty and kitty terminals, and a click enlarges one. Dialogs such as `/model` dim the transcript behind them. Each has a variable:

```bash
CLAUDE_CODE_IMAGE_THUMBNAILS=0
CLAUDE_CODE_DIM_BEHIND_DIALOGS=0
```

Fullscreen also gained tooltips that show a link's address on hover, and a hand pointer over buttons and links in Ghostty, kitty and foot. None of these four features applies on third-party providers.

**2. Decide about invisible characters.** They now appear as `U+` codes, and text that you copy includes those codes. This too is left out on third-party providers. To turn it off, set:

```bash
CLAUDE_CODE_SHOW_HIDDEN_CHARACTERS=0
```

**3. Restore a built-in plugin.** `claude plugin disable --all` now skips built-in plugins that are on by default. If an earlier run of the command turned one off, enable it by name:

```bash
claude plugin enable cc-plugin-<name>@builtin
```

**4. Check where three settings are written.** When your user settings contain `disableAllHooks`, `disableSkillShellExecution` or `"skipWebFetchPreflight": false`, that value now beats the project's `.claude/settings.json`. It doesn't beat `settings.local.json`, so look in that file if your user value seems to have no effect.